**API version as the first check for `temperature`, `top_p` and `top_k`**

`2023-06-01` and `2026-10-21` are Claude API versions with different rules for the sampling parameters `temperature`, `top_p` and `top_k`. Version `2026-10-21` takes none of the three, whichever model is named. Version `2023-06-01` takes a limited set of values, and the set varies with the model and with whether thinking is on. In both versions, a value that isn't accepted produces a 400 error.